Larger fonts and higher contrast are available by specifying "presentation" when asking for a chart. A single request can also cover several charts, using phrasing like "create a 2x2 grid of charts showing...". Both options apply to create-viz, the skill that generates Python visualizations in the Data Analyst plugin, which Anthropic publishes in its knowledge-work-plugins repository on GitHub.